# Design note: limits on waiting and looping in Claude Code automation

An unattended job needs to know where Claude Code can pause or repeat, and what happens when a limit is reached. Four environment variables define these limits.

| Variable | Bounds | Default |
|---|---|---|
| `CLAUDE_CODE_SYNC_PLUGIN_INSTALL_TIMEOUT_MS` | Plugin install stage that includes adding marketplaces | Unset, waits for completion |
| `CLAUDE_CODE_SYNC_SKILLS_WAIT_TIMEOUT_MS` | Wait for the skill list | 5000 ms |
| `CLAUDE_CODE_SYNC_SKILLS_INSTALL_TIMEOUT_MS` | Mid-session skills resync | 30000 ms |
| `CLAUDE_CODE_STOP_HOOK_BLOCK_CAP` | Consecutive hook blocks | 8 |

The plugin timeout belongs to synchronous installation, which `CLAUDE_CODE_SYNC_PLUGIN_INSTALL=1` turns on for `-p` runs so that installation finishes before the first query. Without that switch, plugins install in the background and may be absent on turn one. If the timeout is exceeded, Claude Code proceeds to load plugins from whichever marketplaces were added in time.

The skill list wait arises when `CLAUDE_CODE_SYNC_SKILLS=1` is set (claude.ai authentication required) and a `-p` run starts on a machine that has never synced skills. After the limit, the first query runs with the skills that have arrived.

The resync timeout applies later, when an app built on the Agent SDK reloads skills in the middle of a session. On expiry the reload carries on with what has downloaded, and the rest finishes in the background.

The hook cap counts events instead of time. Once a Stop or SubagentStop hook has blocked the end of a turn that many times consecutively, Claude Code overrides it and ends the turn. Raise the cap for a hook that legitimately needs more iterations, or set `0` to remove it.